Matteo has his token, meeting number and passcode saved in `config.json` and needs them as C++ values his Zoom Meeting SDK program can use.

A sample `LoadConfig()` function in the Meeting SDK Windows reference of the Zoom plugin, a partner-built Claude plugin in Anthropic's knowledge-work-plugins repository, parses the file with the jsoncpp library:

```cpp
#include <fstream>
#include <json/json.h>

void LoadConfig() {
    std::ifstream f("config.json");
    Json::Value config;
    
    if (f.is_open()) {
        try {
            f >> config;
            
            // Extract values
            std::string jwt = config["sdk_jwt"].asString();
            std::string meetingNum = config["meeting_number"].asString();
            std::string passcode = config["passcode"].asString();
            
            // Convert to wstring for SDK
            sdk_jwt = std::wstring(jwt.begin(), jwt.end());
            meeting_number = std::stoull(meetingNum);
            // ...
        } catch (const std::exception& e) {
            std::cerr << "Error parsing config.json: " << e.what() << std::endl;
        }
    } else {
        std::cerr << "config.json not found" << std::endl;
    }
}
```

The file stream goes into a `Json::Value`, and `.asString()` reads each field. The JWT becomes a `std::wstring` for the SDK, while `std::stoull` converts the meeting number. If the file is missing or fails to parse, Matteo sees one of the two messages written to `std::cerr`.